**On my laptop I never export region variables, I just keep named AWS profiles. Am I going to hit the new "region required" error with Claude on Bedrock?**

Not if the profile that the client uses has a region configured. From version 1.x of the `anthropic` Python SDK onward, the `aws_profile` of an `AnthropicBedrock` or `AsyncAnthropicBedrock` client is honoured for region lookup, and a region set there satisfies the requirement. It sits at the end of the lookup, so it takes effect when you pass no `aws_region=` and neither `AWS_REGION` nor `AWS_DEFAULT_REGION` is set. If one of those is present, it wins over the profile. When the profile and the boto3 session have no region either, the client raises `ValueError` at construction.